# Questions about marketplace-declared commands in `claude plugin install --json`

A Claude Code marketplace entry can declare a command that runs to install a plugin, known as a `command` source. The JSON result of `claude plugin install --json` reports on that command whether or not it ran.

**The command was shown but never ran. What does the result contain?**
The `failed` result has a `shownCommand` object. Among its fields are the command text as displayed, the plugin that it belongs to, and a `sha256` of the command.

**What is the `sha256` for?**
Passing it back as `--accept-command <sha256>` accepts precisely that command. The flag requires Claude Code v2.1.271 or later and works only from your own terminal, since it has no effect within a Claude Code session.

**Can a saved hash be reused later?**
Only while the command, the plugin and the marketplace catalog are all unchanged since the command was displayed. After a change to any of them, Claude Code refuses the hash and shows the command once more. Even a change that the accepting run pulls in through its own marketplace refresh counts.

**How does a script notice a mismatch?**
`shownCommand.acceptCommandMatched` is `false` when the supplied hash doesn't match the command currently displayed. The new command should be reviewed before a re-run with its own `sha256`.

**The command did run. How can I tell how it went?**
Claude Code v2.1.330 or later adds two fields. `commandFailed: true` covers an error exit, a kill by a signal, and a timeout. `commandPrinted: true` means that the install succeeded and the command wrote something to stderr.